Claude Code's notice about `auto` tells you that your session uses the default auto-compact window at 400K on a current native 1M model, such as Sonnet 5 or Opus 4.7 and later. It reads:

```text
This session is on auto, which now autocompacts near 400k tokens instead of 1m to lower the cost of long sessions. To opt out, run /autocompact 1m.
```

The 400K value exists to cut cost: when compaction runs sooner, later requests are smaller, so a long session uses fewer tokens.